**Bundle ID and Bundle target ID lookups that end in `404`**

`{bundle_id}` and `{target_id}` are the path placeholders for a Bundle and a Bundle target in the beta Claude Tag API (Claude Enterprise organizations only). A valid Bundle ID yields `404` when the Bundle doesn't exist or belongs to another organization, and a well-formed request receives that `404` even if it has other errors. A valid target ID yields `404` in three cases: the target belongs to another Bundle, it was detached, or it names a channel or workspace that isn't set up in Claude Tag anymore.